**Choosing a calendar connector when the company runs on Outlook**

A friend showed Priya how Claude listed tomorrow's meetings and spotted a conflict. Priya coordinates shipments at a logistics company, and she wants the same kind of help with her packed schedule. Her friend told her to connect Google Calendar, but Priya's company books everything in Outlook and holds its meetings in Teams.

The Google Calendar connector is the wrong choice for her work calendar. That connector has her sign in to a Google account, and Claude accesses only data from the Google account that she connects. For organizations that use Outlook or Teams calendars, Claude's Microsoft 365 connector is the one to use instead. Priya should set up Microsoft 365 for her work schedule and leave the Google Calendar connector for calendars that live in a Google account.